**Q: What is GleanMark? I saw it in the Claude marketplace and couldn't tell what it does.**

GleanMark is a trademark research plugin listed in the Claude marketplace. Once added, it gives Claude live search of USPTO (United States Patent and Trademark Office) trademark records, conflict screening, and research into TTAB proceedings and office actions. TTAB stands for the Trademark Trial and Appeal Board. The listing's tagline sums up the scope as "Live USPTO trademark search, conflict screening, and TTAB and office-action research across 14M records." In practice, GleanMark lets you put questions about U.S. trademarks to Claude and get answers drawn from the current record, with results that cite USPTO serial and registration numbers.